`contact_center_asset_library:read:admin` is a Zoom Contact Center classic OAuth scope whose APIs are Get an asset, List assets, Get an asset category and List asset categories. `contact_center_asset_library:write:admin` manages the same library: it creates, updates and deletes assets and asset categories, and it also covers Duplicate an asset and Delete asset items. Both scopes appear in the Zoom plugin's oauth skill in anthropics/knowledge-work-plugins.